`kicad-checks` is one of the two components of PCB Checker for KiCad, a plugin in the Claude marketplace on claude.com. Its description gives three occasions for use: before checking a KiCad board or schematic, before someone orders a PCB (printed circuit board), or when someone asks about DRC or ERC findings, Gerber files, drill files or a parts list from a KiCad design.